`getBearerTokenProvider` and `DefaultAzureCredential` are the two imports used to set up Azure AD (Microsoft Entra) authentication for `@anthropic-ai/foundry-sdk`, the TypeScript SDK for Claude on Microsoft Azure AI Foundry. Both come from the separate `@azure/identity` package. `DefaultAzureCredential` creates the credential, and `getBearerTokenProvider` turns that credential and a scope into the token provider.

```ts
import { getBearerTokenProvider, DefaultAzureCredential } from '@azure/identity';
```